**Active, Rarely used, Unused: statuses for Claude Tag skills**

Active, Rarely used and Unused are the three statuses that Claude Tag analytics displays for the skills an organization has attached in its Slack channels. They appear together with runs, meaning how often Claude runs a skill. The table that carries them is named Skill health, and it belongs to the Skills view, which Anthropic's changelog introduced in beta on October 26, 2026.